Which worker answers count as finished is determined by a bookkeeping script, not by the Claude Code session running the show. Once all workers of a wave have returned, the session runs the script's `answers` command, written here with SCRIPT for the script, DIR for the run directory and {Q1}, {Q2} for query file stems:

```
SCRIPT answers DIR {Q1} {Q2} …
```

Its own contact with an answer file goes no further than an existence check with `test -s`. This division of labour is a rule of the siege skill in the math-proof plugin.